# How to read a File's metadata on Google Cloud or Microsoft Foundry

This procedure calls Get File Metadata, from Claude's Files API, with curl on two platforms: Google Cloud (Anthropic managed) and Microsoft Foundry.

**1. Set the File's ID.** Put it in `FILE_ID`. Both URLs end with it.

**2. On Google Cloud (Anthropic managed), fill in the URL variables.** Set `ANTHROPIC_GOOGLE_CLOUD_PROJECT` and `ANTHROPIC_GOOGLE_CLOUD_WORKSPACE_ID`. They become path segments on `claude.googleapis.com`, with `locations/global` between them and `invoke` ahead of the files path. The command runs gcloud inline to obtain the access token that it sends as the bearer token:

```bash
curl https://claude.googleapis.com/v1/projects/$ANTHROPIC_GOOGLE_CLOUD_PROJECT/locations/global/workspaces/$ANTHROPIC_GOOGLE_CLOUD_WORKSPACE_ID/invoke/v1/files/$FILE_ID \
    -H 'anthropic-version: 2026-10-21' \
    -H "Authorization: Bearer $(gcloud auth application-default print-access-token)"
```

**3. On Microsoft Foundry, set the resource and the key instead.** `ANTHROPIC_FOUNDRY_RESOURCE` is the first part of the host name, the path begins with `/anthropic`, and `ANTHROPIC_FOUNDRY_API_KEY` is passed in the `api-key` header:

```bash
curl https://$ANTHROPIC_FOUNDRY_RESOURCE.services.ai.azure.com/anthropic/v1/files/$FILE_ID \
    -H 'anthropic-version: 2026-10-21' \
    -H "api-key: $ANTHROPIC_FOUNDRY_API_KEY"
```

**4. Read the result.** Anthropic's sample 200 response for Get File Metadata describes a PDF of 102400 bytes named `document.pdf`, with `downloadable` set to `false` and an `expires_at` one month after `created_at`:

```json
{
  "id": "file_011CNha8iCJcU1wXNR6q4V8w",
  "created_at": "2025-04-15T18:37:24.100435Z",
  "filename": "document.pdf",
  "mime_type": "application/pdf",
  "size_bytes": 102400,
  "type": "file",
  "downloadable": false,
  "expires_at": "2025-05-15T18:37:24.100435Z"
}
```

When adapting a script from one of these platforms to the other, change the URL and the credential header together. The `anthropic-version: 2026-10-21` line is identical in both commands.